The app's domain, for an OAuth app that supports Sign in with Claude (beta), is derived from its homepage. You take the homepage's hostname and strip a leading `www.` if there is one, so `https://www.example.com` yields `example.com`. Publishing asks for proof of this domain and no other. It must be a domain of your own, because a hosting service's shared domain doesn't qualify, and you need to be able to edit its DNS records unless your organization has already proven it.